**Q: I'm new to serving Agent Skills over MCP. Given a skill's path, how do I work out the address of its main instructions file? And should the address of the folder itself end in a slash?**

Every Agent Skill has a required `SKILL.md` at its root, and SEP-2640 (the Model Context Protocol Skills Extension proposal, created 2026-04-23, status Final) makes that file always addressable as `skill://<skill-path>/SKILL.md`. Here `<skill-path>` is the `/`-separated path locating the skill's directory.

To get the root directory, remove the `/SKILL.md` suffix and add no trailing slash. For a skill at `acme/billing/refunds`:

```
skill://acme/billing/refunds/SKILL.md
skill://acme/billing/refunds
```

The first URI is the instructions file, and the second is the skill's root directory.